A computer science student let Claude Code restructure his course project and now has to understand every change before his code review. He wants to see the changes one at a time and keep track of how far along he is.

The pane in Replay Theater, a Claude Code mod from the anthropics/claude-code-playground repository, is laid out for this. It shows one edit at a time: the file, the tool Claude used, a count of added and removed lines, and a short diff in red and green. A strip of numbered cells shows every step, with the current one highlighted, and the header reads like "step 2 of 5". Prev, Next and Close buttons move through the steps.

For an Edit step, the diff is between `old_string` and `new_string`, not the whole file, and the file's line numbers aren't shown.